While reviewing the saved history of an escape-room hint agent, a designer spots a puzzle solution in an old revision of one note. She can open that revision, but her attempt to scrub it fails with HTTP 403.

She holds `roles/claude.viewer` on Claude Models on Google Cloud (Anthropic managed). That role includes `memoryStores.get`, which is enough to read a memory store's version history. Redacting a memory version is a separate operation:

```
POST /v1/memory_stores/{memory_store_id}/memory_versions/{memory_version_id}/redact
```

This route requires the IAM permission `memoryStores.update`, the same one that covers creating, changing and deleting a memory. There is no dedicated redact permission. `roles/claude.user` and `roles/claude.admin` include `memoryStores.update`, and the Viewer role lacks it. A teammate with the User role can make the call, or the designer can be granted that role on the Google Cloud project.